**`agent-memory-2026-07-22` replaces the Managed Agents beta value**

`agent-memory-2026-07-22` opts a request in to the memory store endpoints of Claude Managed Agents (beta). It is a substitute for `managed-agents-2026-04-01` and must not be combined with it. A memory store request that sends both values in `anthropic-beta` gets a 400 error back. The correct header line is:

```
anthropic-beta: agent-memory-2026-07-22
```

SDK users do not have to write this line, because the SDK sets it on `client.beta.memory_stores.*` calls.